An installer for a sheet-music annotation tool has to drop an Anthropic settings file onto machines of several kinds, and its author has been guessing at the destination path for each operating system.

The Claude SDK follows a fixed order to locate the configuration directory, written `<config_dir>`, which holds profiles (named configuration files that the `ant` CLI also reads). When `ANTHROPIC_CONFIG_DIR` is set, that path is used. Otherwise the directory is `~/.config/anthropic` on Linux and macOS, and `%APPDATA%\Anthropic` on Windows.

A profile called `studio` thus belongs at `~/.config/anthropic/configs/studio.json` on a Mac or Linux machine and at `%APPDATA%\Anthropic\configs\studio.json` on Windows. To choose the location explicitly, set the variable:

```bash
export ANTHROPIC_CONFIG_DIR=/opt/sheet-music/anthropic
```

The SDK then looks for the profile at `/opt/sheet-music/anthropic/configs/studio.json`.